Monday's access list at a comic-book publishing tool has three lines: a newcomer known only by email, a colleague moving into engineering, and someone who left on Friday. The developer who automates these changes to the Anthropic organization wonders whether one call covers them.

The Admin API uses a separate call for each, and they identify people differently. Invites go by email address, while existing members are addressed by user ID. In the Python SDK:

```python
client.beta.organization.invites.create(email="user@example.com", role="developer")
client.beta.organization.users.update("user_...", role="developer")
client.beta.organization.users.remove("user_...")
```

The invite and the update both take `role`, here `"developer"`. Removal takes just the `user_...` ID. To find the ID of the colleague or the leaver, the script can loop over `client.beta.organization.users.list(limit=10)`, whose items carry `id`, `email` and `role`.